**Support desk primer: reading tickets about Claude Platform OAuth links**

Your product links to Claude through Claude Platform OAuth, which is a Beta Service and can change. These ticket excerpts show how to interpret what customers write.

*"Engineering asked me for the ID that begins with `ocon_`. What is it?"*
That prefix marks a connection, the record of a link to our app. The prefix covers both kinds of connection, so find out which kind the ticket concerns.

*"I signed in with Claude. Why isn't my company paying for usage?"*
Signing in creates a sign-in connection between that person's Claude account and our app. An access token from such a connection bills nobody. Billing depends on a customer's connection, which joins the company's Claude organization to one of our user profiles.

*"Where do I find my user profile?"*
The user profile is our record. It lives in our Claude organization and represents that customer; it isn't kept in the customer's organization.

*"Our sister company is already linked. Can our usage go on its link?"*
An access token from a customer's connection can bill that customer alone. It can't be used to charge a different customer.

*"I have the Billing role, not Admin. Am I an administrator?"*
Yes. In Claude Platform OAuth, a member of a Claude organization counts as an administrator with either the Admin role or the Billing role. Don't carry this definition over to other features, because it applies only to Claude Platform OAuth.

*"I saw `user_profile_already_linked`."*
Either the customer's organization is already linked to our app through a different user profile, or the profile is already linked through a different organization.